A makerspace runs a kiosk beside its laser cutter, where people ask about settings for plywood or acrylic. The developer has the machine's manual on disk and wants to hand it over once, then refer to it by a short identifier.

The Files API on the Claude API does this. In the Python SDK, the file is opened in binary mode and uploaded as a tuple of name, file object and MIME type. The returned `id` goes into a `document` block, with the question after it.

```python
import anthropic

client = anthropic.Anthropic()

with open("/path/to/document.pdf", "rb") as f:
    file_upload = client.files.upload(file=("document.pdf", f, "application/pdf"))

message = client.messages.create(
    model="claude-opus-5-6",
    max_tokens=1024,
    messages=[{
        "role": "user",
        "content": [
            {"type": "document", "source": {"type": "file", "file_id": file_upload.id}},
            {"type": "text", "text": "What settings are listed for plywood?"},
        ],
    }],
)
```

Amazon Bedrock and Google-managed Claude Models on Google Cloud accept base64 sources only. Microsoft Foundry needs a Hosted on Anthropic deployment for `file_id`.